An analyst at an investment fund works on matters touching Italy, Luxembourg and Singapore. Before relying on a research tool, she wants to know where it goes deep and where it only has some material.

The Claude marketplace listing for Aptus.AI - NextOS describes coverage in tiers. Italian and EU law are covered in depth. Luxembourg is covered in depth for financial-market regulation specifically. Beyond those, the plugin offers legislation and regulatory sources from other jurisdictions, including France, the UK, the US, San Marino, Hong Kong and Singapore; the listing does not describe these as in-depth. Her Italian questions and her Luxembourg financial-market questions fall within the deep coverage, while Singapore belongs to the additional group. The listing gives the full list of sources at https://aptus.ai/en/enterprise/our-technology/#sources.